Suppose a developer tests the workspace reserved for customers eligible for zero data retention (ZDR), calling a Claude model that the company's terms cover, and the call fails. Switching that workspace to 30-day retention is not the fix. Until ZDR access is turned on, such a call returns the `400` error for model-specific data retention requirements or a `404`. An error that persists is a matter for the company's Anthropic account team.